**I just created a region in Zoom Contact Center. How do I put people in it, and how can I see who is already there?**

Both jobs use one path, `/contact_center/regions/{regionId}/users`, where `{regionId}` is the ID of your region. Send POST to assign users to the region, which is the operation with ID `AssignUsersToARegion`. Send GET to list the region's users.

```
POST /contact_center/regions/{regionId}/users
GET  /contact_center/regions/{regionId}/users
```

These are two of the seven operations that the Contact Center reference in the partner-built Zoom plugin for Claude lists under its Regions tag, and they run against the base URL `https://api.zoom.us/v2`.